# Code review: a credential helper for `awsCredentialExport` in Claude Code

A team's Amazon Bedrock account requires cross-account credentials that differ from those the AWS default credential provider chain resolves. A pull request points Claude Code's `awsCredentialExport` setting at a helper script. The script asks on the terminal which account to use, then prints:

```json
{
  "Credentials": {
    "AccessKeyId": "value",
    "SecretAccessKey": "value",
    "SessionToken": "value"
  }
}
```

**Approved: the choice of setting.** `awsCredentialExport` fits this case because it fires at session start and at every credential reload, regardless of whether the default chain's credentials are still valid.

**Change requested: drop the question.** Claude Code launches this command with no terminal (TTY) attached to standard input, output, or error, and it captures the output without displaying it. The account has to be decided without a terminal prompt.

**Approved: the JSON shape.** The output must be JSON, and these keys sit correctly under `Credentials`. Claude Code also accepts the flat form produced by `aws configure export-credentials --format process`, where the same keys appear at the top level.

**Suggestion: add `Expiration`.** The field is optional, so the current output is valid, but leaving it out means Claude Code caches the credentials for one hour. Given a valid ISO 8601 value, Claude Code instead caches them until five minutes before that time. The revised output would be:

```json
{
  "Credentials": {
    "AccessKeyId": "value",
    "SecretAccessKey": "value",
    "SessionToken": "value",
    "Expiration": "2026-01-01T00:00:00Z"
  }
}
```

With that timestamp, the cached credentials are kept until 23:55 UTC on December 31, 2025.